**Worked example: looking for learning material through O'Reilly's Claude plugin**

Suppose a developer wants to build a new skill and has not decided whether to read, watch or attend something live. The O'Reilly plugin, listed in the Claude marketplace, addresses this kind of search. Its purpose is to let users discover O'Reilly's expert learning content by connecting Claude to O'Reilly's catalog of resources for developing technical and professional skills.

**Step 1: Add the plugin.** The developer visits the O'Reilly listing at claude.com/marketplace/plugins/oreilly and follows "Add to Claude", which opens in a new tab.

**Step 2: Note the tool.** The listing's Tools section has a single name in it, `search_oreilly_content`. No second tool appears there.

**Step 3: Describe the need.** The listing's instruction is short: "Just tell Claude what you're looking for". The developer states the subject they want to learn.

**Step 4: Review the recommendations.** The listing says that the result is a set of top recommendations from O'Reilly. The formats it names line up with the developer's open question. Someone who prefers reading can look at the books, and someone who prefers watching can look at the video courses. Upcoming live events suit a person who wants to attend a session, while curated learning plans are a further option. The listing adds "and more" after these four, so other kinds of material may be recommended as well.